**We've always relied on take-home tests for engineering hires. Aren't those still a solid way to see what a candidate can do?**

Anthropic's case study on the recruiting company micro1 argues otherwise. It says take-home tests give little real insight into a candidate's abilities, because up to 85% of candidates use AI to complete the exercises. The case study also faults two other staples of traditional technical recruiting: resumes alone cannot determine whether someone should get an interview, and manual screening calls consume countless recruiter hours. It adds that qualified applicants get overlooked when recruiters lack the bandwidth to evaluate everyone properly.